Volunteers at a community food bank scan paper sign-up sheets, and partner groups email over bar graphs of monthly donations. The one developer on the team already sends these pictures to Claude through the Messages API, but has been rewording prompts by trial and error to pull out the fields and figures, with no tested approach to follow.

The Claude cookbook has a multimodal recipe for this kind of work, at https://platform.claude.com/cookbook/multimodal-getting-started-with-vision. It offers tips and best-practice techniques for vision tasks, meaning tasks where Claude takes images as input, and interpreting charts and extracting content from forms are among the tasks it addresses. Those match the donation graphs and the sign-up sheets. For the request itself, the Messages API reference at https://platform.claude.com/docs/en/api/messages/create includes example API calls involving images. Claude's image interpretations should still be reviewed and verified.